**Choosing a pairing when the advice must be inspected**

A team tuning an agent may need to look at the guidance that its executor (the top-level `model`, which does most of the generation) receives from the Claude API advisor tool, a beta feature. That calls for an advisor that answers in plaintext, and Claude Opus 4.8 is one. The executor must then be `claude-opus-4-8`, `claude-opus-4-7`, `claude-opus-4-6`, `claude-haiku-5-5`, `claude-sonnet-5`, `claude-sonnet-4-6` or `claude-haiku-4-5`, since no other executor accepts `claude-opus-4-8` as advisor. The same seven-model limit applies to a `claude-opus-4-7` advisor. Plaintext guidance arrives in the `text` field of an `advisor_result`.